# Interactive and Scheduled Runs of report-pack Compared

The report-pack skill in Anthropic's Small Business plugin delivers an owner's recurring report by running `report-builder` (the pack), then `business-pulse` (a context snapshot), then a single delivery. How much Claude says to the owner depends on whether the run is interactive or scheduled.

| Moment | Interactive run | Scheduled run |
|---|---|---|
| Spec confirmation | Once for a brand-new pack, none for a saved one | None |
| Cadence offer | One time only, after a run the owner found useful | None |
| Closing offers | At most three | None |

**Confirming the spec.** `report-builder` looks at its saved definitions first, and a saved pack reruns with no new interview. The skill explains that re-asking someone to describe a report they defined last month is the fastest way to make the command feel broken.

**Offering the schedule.** Claude asks plainly, for example "Want this every Monday morning?" Asking before the owner has seen a pack would be, in the skill's words, "a subscription pitch." A yes saves the cadence with the report definition in `report-builder`, confirmed in one line. A no or silence ends the offer for good.

**Closing.** An interactive run ends with one line on what was delivered, then the next-step offers, leaving out any that the owner declined that session. "cash forecast" runs `cash-flow-snapshot` for a cash question, "who owes me money" runs `invoice-chase` for overdue accounts receivable (AR), and "build me a report" runs `report-builder` to change what the pack tracks.

**Scheduled runs.** Each one repeats Steps 1 through 3 (pack, pulse, delivery) with no questions, no re-confirmation and no cadence offer. The skill reasons that a scheduled report which asks the owner anything has stopped being scheduled.